**What does my server have to have in place before it can receive Zoom webhooks alongside Server-to-Server OAuth? I'd like the must-haves rather than the nice-to-haves.**

The partner-built Zoom plugin for Claude, in Anthropic's knowledge-work-plugins repository, lists them under "Hard Requirements" in its "Server-to-Server OAuth With Webhooks" guide. Three concern reachability and trust. Your webhook endpoint must be public and served over HTTPS. It must handle `endpoint.url_validation`, the URL validation event. It must also verify request signatures and/or follow Zoom's verification guidance. A fourth requirement concerns speed: respond `200` quickly and do heavy processing asynchronously. Within the plugin, the zoom-webhooks skill is the one assigned to receiving events, handling URL validation and verifying signatures.